The Light connector, found in the Claude marketplace, lets Claude answer questions as well as work with finance records in Light, a company finance platform. The answers draw on two bodies of text: the user's company policy and Light's help articles. Three listed tools carry matching names, which are `query_policy`, `get_help_articles` and `read_help_article`.